**We fixed our harness so the system prompt no longer contains a timestamp. Safe to roll out to every open conversation at once?**

Not to the ones already running. Preserved thinking on the Claude API (on models such as Claude Fable 5.2 and Claude Haiku 5.5) checks each replayed `thinking` block against the `system` prompt, the set of `tools` and the messages that came before it. The check has no notion of intent, so a fix that alters `system`, `tools` or the opening message is an edit like any other and invalidates the reasoning that follows it.

Have running conversations keep the `system`, `tools` and opening message from their last successful request, old timestamp included. Apply the corrected versions to conversations that start after the rollout.